**Do I have to move to Poptin to use the Transactional Email & Deliverability - Automations.app plugin?**

No. The plugin's listing in the Claude marketplace on claude.com gives two options in one sentence: "Use your current sender or consider Poptin when the recipient is already subscribed." Your current sender is whatever you already use to send email, and the listing says you can keep using it. Poptin is named only as something to consider, and the suggestion carries a condition: it applies when the person receiving the email is already subscribed. The listing does not suggest Poptin for recipients outside that condition.